# Questions about the limits of custom roles on Claude Enterprise plans

Custom roles are permission sets that decide what members with the "Custom" role can access in a Claude Enterprise plan organization. Administrators sometimes find that something other than the role determines the outcome.

**Why can't our Owner change a particular feature in organization settings?**
The feature may be under a platform-level override. Anthropic can force-enable or force-disable certain features for an organization as part of its contract, and organization settings cannot alter those choices.

**A member we set to "Custom" now shows a different role. What happened?**
This occurs in organizations that use SCIM directory sync with group mappings enabled, where the sync owns every member's role. A member who was set to "Custom" before group mappings were enabled reverts to their mapped role at the next full sync. The exception is a member who belongs to an identity provider (IdP) group mapped to "Custom," who keeps that role.

**Can we use an organization-wide toggle to suspend an admin permission?**
No. An admin permission opens an administrative area such as billing, identity, or privacy, and it sits outside the precedence chain used for capabilities. Neither an organization-level toggle nor the member's own settings gate it. When a member's custom role grants an admin permission, the member has that access.

**Does that also hold for capabilities such as Claude Code or web search?**
Capabilities behave differently. An Owner or Primary Owner can disable a feature for the whole organization, and once that main switch is off, no custom role can grant the feature to anyone.